`voyage-code-2` is Voyage AI's embedding model optimized for code retrieval. The Claude Cookbooks embeddings guide claims that it is 17% better than alternatives at that task and says it is also state of the art on general-purpose corpora. Compared with the generalist `voyage-2`, it offers 4x the context length, which allows more flexible usage. The guide notes one cost: latency is slightly higher.